A consultant who advises hospital finance teams keeps getting questions about what healthcare services are priced at, and she already does much of her thinking and drafting in Claude. She wants pricing figures she can ask about in that same place instead of switching to another program each time.

The Turquoise plugin, listed in the Claude Marketplace on claude.com, is meant for this. Its listing describes it in one line: "Query Turquoise's proprietary healthcare pricing data." Connecting Turquoise to Claude lets her explore Turquoise Health's healthcare pricing data from within Claude. The data is proprietary to Turquoise, and the plugin is the link between that data and Claude. To set it up, she opens the Turquoise listing at claude.com/marketplace/plugins/turquoise and selects "Add to Claude," which opens in a new tab.